Alan Rao's model picker shows raw identifiers to his non-technical colleagues in a marketing team, and they keep asking him what each cryptic string means. He considered writing friendly labels by hand.

The Claude API's beta Get a Model endpoint, `GET /v1/models/{model_id}`, already supplies a readable name alongside the identifier. Its example response describes a model with `id` `claude-opus-5-5`, `display_name` "Claude Opus 5.5", `line` `opus` and `lifecycle` `active`. The relevant fields from that example:

```json
{
  "id": "claude-opus-5-5",
  "display_name": "Claude Opus 5.5",
  "lifecycle": "active",
  "line": "opus"
}
```

Alan can show `display_name` as the label his colleagues see, keep `id` as the value his code stores, group entries by `line`, and display `lifecycle` next to each one.